**Which Model Builder worker talks to CapIQ and Daloopa?**

Only `data-puller` does. In the Model Builder managed-agent template from Anthropic's anthropics/financial-services repository, `data-puller` is one of three leaf workers, the worker agents among which the job is divided. Its tools are `Read` and `Grep`, and its connectors to CapIQ and Daloopa are read-only. The other two leaf workers, `builder` and `auditor`, have no connectors at all. `data-puller` also lacks the `Write` tool, which the template gives to `builder` alone.